**The Artifact object in List Code Artifacts**

The `data` array returned by List Code Artifacts (`GET /v1/compliance/apps/code/artifacts`) in Anthropic's Compliance API holds one object per Artifact. Each object has ten fields: `id`, `artifact_type`, `name`, `organization_uuid`, `owner_user_id`, `published_version_id`, `read_mode`, `updated_at`, `user` and `versions`. Five of them can be null: `name`, `owner_user_id`, `published_version_id`, `updated_at` and `user`. The `versions` array contains metadata only, and it is empty for a Claude Doc or a Claude Sheet.